**Reading 3 results instead of 30**

Checking the failure rate of 30 services, the small programs that run an online store, takes one tool call per service. In an ordinary AI agent built on Claude, each of the 30 results is added to the following request and then stays in all later ones. The same check can deliver just 3 results if Claude writes a short piece of code that performs the calls, sorts what comes back and retains the 3 highest. Having Claude write that code is programmatic tool calling.